**Claude's own earlier reply goes back up to the API when I return a tool result. It was charged when generated. Is it charged to the task budget again as input?**

No. Inside an agentic turn, each message counts once against the task budget, however many times your client resends it. In Anthropic's three-request audit example, the user's message was transmitted three times and the first assistant message twice, and neither was deducted more than once. The per-request charges were 5,000, 6,800 and 7,200 tokens, so the turn used 19,000 of its 100,000. Only newly generated tokens and unseen content such as tool results lowered the countdown. Task budgets are in beta on the Claude API and need the `task-budgets-2026-03-13` header.